**An undersized `task_budget` can cause refusal-like behavior**

`task_budget`, the beta advisory token allowance for an agentic loop in the Claude Messages API (header `task-budgets-2026-03-13`), changes how a supported model approaches work. Given a budget that is clearly insufficient, such as 20,000 tokens for a multihour agentic coding task, Claude Opus 5.6 or another supported model might decline the task, scope it down aggressively, or stop early with a partial result rather than start work it cannot complete. If that happens unexpectedly after a budget is added, raise the budget before debugging any other parameter.